`./start.sh`, the script that polls for sessions in the claude-quickstarts OpenShell demo for Claude Managed Agents, is also the means of concurrency. It is run in as many terminals as the number of concurrent sessions wanted, and the environment, being a queue, spreads sessions across them. Additional hosts work too, with a caveat. A sandbox lives on one host's gateway, OpenShell's local sandbox service, so a follow-up message that another host claims starts with an empty `/workspace`.